Knowing that an argument is a string leaves open which strings make sense for it. For a Claude API tool such as the Python function `get_current_datetime`, the `date_format` argument is explained to Claude with the text "A string specifying the format of the returned datetime. Uses Python's strftime format codes." That text goes in the `description` key of the argument's own property inside `input_schema`. Each argument should get detailed wording of this kind, separate from the description of the tool as a whole.